Why might federated tokens work in a Claude Platform organization's default workspace but not in another one? Under Workload Identity Federation, the service account that a token acts as must be a member of a workspace before the token can act there, and only the default workspace grants that membership implicitly. Other workspaces need explicit memberships. The Admin API manages them with `GET` and `POST` on `/v1/organizations/service_accounts/{service_account_id}/workspaces`, and removes one with `DELETE` on `.../workspaces/{workspace_id}`.